**Our prompts are long, and I'd like a model picker that hides any Claude model with less than 200,000 tokens of context. How do I build that list in Python?**

The Models API reports the context window as `max_input_tokens`, so test that field on each model from `client.models.list()`:

```python
[m for m in client.models.list()
 if (m.max_input_tokens or 0) >= 200_000]
```

Writing `or 0` makes an empty value count as zero, which leaves that model out. To narrow the picker further, join a capability test to the size test. This version also requires adaptive thinking:

```python
[m for m in client.models.list()
 if m.capabilities and m.capabilities.thinking.types.adaptive.supported
 and (m.max_input_tokens or 0) >= 200_000]
```

Iterate the list result directly, since it auto-paginates, and avoid `.data`.